**Separate or shared: two credentials of a multi-install MCP tunnel in Claude Enterprise**

When one Claude Enterprise MCP tunnel is served from more than one cluster or host, each location runs an install of the tunnel stack. Two credentials need a plan, the connect token and the certificate authority (CA), and the best practices point in opposite directions for them because each one solves a different problem.

| | Connect token | Your own CA |
| --- | --- | --- |
| Recommended scope | One per install | Shared between clusters |
| Problem it addresses | Revoking a token | Replacing a CA |
| What the practice preserves | Connections of the other installs | Room under the tunnel's CA limit |

For connect tokens, the concern is how far a revocation reaches. If every install has a token of its own, revoking one of them leaves the rest of the installs connected.

For CAs, the concern is capacity. No tunnel can hold more than two CAs at once, so clusters that share your own CA leave space for a replacement CA when the time comes.

Sharing a CA calls for care when an install is removed. Once a CA is revoked, requests fail immediately on any install that still uses it, until an Owner adds it again or you replace it. Before retiring a cluster or host, print the CA fingerprint of each install, and leave in place any CA that a remaining install uses or still has to move to.